Who may reach the custom Agent Skills in a workspace when Claude runs through AWS? Uploaded Skills are open to everyone with access to their workspace, so the question reduces to who holds that access. On Claude Platform on AWS, the cloud provider's IAM settles it. Access can be allowed or refused for an individual workspace by naming that workspace in an IAM policy.